**After I deploy an app on Vercel, what handles speed and protection? Do I have to set up a firewall myself?**

Two Vercel products cover this, according to Vercel's listing on the Claude Marketplace. For speed there is Vercel CDN, its content delivery network: the listing says that, when deployed, every app is milliseconds away from the user. For protection there is Vercel Firewall, and the listing says deployed apps are secured with it automatically, which answers your second question. Vercel makes both claims while describing how an idea becomes a Next.js web app with v0 and is then built further with either v0 or Claude.